**Using `/status` to restore Claude Code's worktree tools**

`/status` lists the setting sources that a Claude Code session loaded, which shows where to look when `permissions.blockWritesOutsideWorkingDirectories` has taken away the `EnterWorktree` and `ExitWorktree` tools. Run the command in the session, remove the key from every file that sets it, and then restart Claude Code. If managed settings set the key, ask your administrator whether the policy should change.